A developer of a knitting-pattern generator tests new ideas by trial and error. She adds a capability to a request, sends it to Claude on AWS, and waits to see what breaks. Twice this month the experiment cost a morning.

A quicker check exists for Claude in Amazon Bedrock on the `bedrock-mantle` endpoint:

1. Find the feature in the Claude Platform Features overview.
2. Open that feature's page and read its Availability section.
3. Look for the entry "Amazon Bedrock", which is the name that section uses for `bedrock-mantle`.

Some features need no lookup. Prompt caching, thinking, tool use, citations and structured outputs are supported on `bedrock-mantle`, and Resumable Messages is supported in beta. The Files API, Message Batches and server-side tools such as web search are not. The three steps settle any feature outside those lists.